Before a script can fetch daily per-user metrics from the Claude Code Analytics API, it needs the right credential. Anthropic's two product analytics APIs use different key types, made in different places by different roles. For Claude Code metrics in a Claude Platform organization, the person to ask is an organization admin, and the place is the Claude Console's Admin keys page. The result begins with `sk-ant-admin01-` and is called a Console Admin API key. It won't work against the Claude Enterprise Analytics API.